**Q: Spotted `extra_headers` in a colleague's Claude code. Are there sibling options, and is anything risky about them?**

It's one of three request options in the Anthropic Python SDK for explicitly sending an extra parameter; the others are `extra_query` and `extra_body`. They are how you send parameters that the typed methods don't document. A header is passed like this:

```python
from anthropic import Anthropic

client = Anthropic()
client.messages.with_raw_response.create(
    max_tokens=1024,
    messages=[{"role": "user", "content": "Hello, Claude"}],
    model="claude-opus-5-6",
    extra_headers={"anthropic-version": "My-Custom-Value"},
)
```

The risk is precedence. A value passed through an `extra_` option overrides a documented parameter that has the same name, so for security reasons only trusted input data should go into these options. This particular example also overrides a default header, which might cause incorrect types and other unexpected or undefined behavior in the SDK.